**`get pods -l anthropic.com/role=sandbox -o wide`: names and addresses of sandboxes**

`kubectl get pods` with this label selector shows the sandbox pods of self-hosted Claude Managed Agents in the `cma` namespace, along with their addresses:

```bash
kubectl -n cma get pods -l anthropic.com/role=sandbox -o wide
```

The output is the starting point for the ping check, which tests whether pings bypass network policies. Choose two pods that are running and in which no session has run a command. If fewer than two qualify, start two sessions of an agent that has no tools and send a message to each.